**Learning a formula by handling it: interactive canvases in Claude.ai**

A student can compute a formula correctly and still have no idea what one strange value will do to the answer. That sense comes from handling the data: moving a point and watching what changes. In a chat on Claude.ai, Claude can supply something to handle by building an interactive blank canvas directly in the conversation. The technique suits any subject where the learner can calculate a result but cannot predict how it will move, such as regression or probability, and it is quick enough to use in the middle of a study session.

Claude Academy's linear regression example shows the idea. Claude hands the student an empty scatter plot. Clicking places a point, dragging moves it, and the fitted line responds. The student has probably read that big misses count for more because distances are squared. Placing an outlier by hand and seeing the line pull toward it is what makes that squared-distance weighting click.

The scatter in this example has two toggles, one for residuals and one for influence. A residual is how far off a point is from the line. Influence asks a different question, which is how much the fit depends on that point. With the influence toggle on, a halo appears around whichever point the fit depends on most. Dragging separates the two ideas: when a point is pulled to the edge of the plot, its halo grows even if the point sits right on the line.